Six teams at a food-delivery company call the Claude API, each in a different language, and a platform engineer is writing one shared guideline: "log the name of the error, such as `rate_limit_error`." She copies the Ruby team's line into the Java and Go examples, and neither compiles.

The Claude API error type string is available in all six SDKs, but the accessor is not spelled the same way everywhere:

| SDK language | Accessor |
|---|---|
| Python | `.type` |
| TypeScript | `.type` |
| Ruby | `.type` |
| PHP | `.type` |
| Java | `.errorType()` |
| Go | `.Type()` |

Four languages share `.type`. Java's version is a method with a longer name, and Go's is a capitalized method, called on the `*anthropic.Error` obtained through `errors.As`. Each one reports the same API error type, for example `"overloaded_error"` or `"invalid_request_error"`, so the guideline can keep one vocabulary and list the accessor per language.